**Q: My understanding is that in LSEG's `/analyze-bond-basis` command I don't have to tell Claude which bond is cheapest to deliver, because the futures pricing call supplies it. Is that correct?**

A: Yes, that is correct. The `/analyze-bond-basis` command in the LSEG Financial Analytics Plugin tells Claude to call `bond_future_price` with the future's RIC, an identifier such as FGBLc1 for the Euro Bund. From that call Claude extracts the identifier of the cheapest-to-deliver (CTD) bond, along with four other items: the fair price, the delivery basket with its conversion factors, the contract DV01 and the delivery dates. This is the second step of the workflow, and the CTD identifier it yields is then passed to `bond_price` in the third step.